**"Live Transcription" example in the Zoom plugin**

"Live Transcription" is a Windows example for the Zoom Video SDK, included in the partner-built Zoom plugin in Anthropic's knowledge-work-plugins GitHub repository. Its file is `partner-built/zoom-plugin/skills/video-sdk/windows/examples/transcription.md`, and it supplies C++ code for real-time speech-to-text. As the official sample, it names `VSDK_TranscriptionAndTranslation`, which sits in Zoom's videosdk-windows-rawdata-sample repository at github.com/zoom/videosdk-windows-rawdata-sample.